Authorization server metadata needs one required addition and one optional addition for Claude Managed Agents workload authorization grants (beta, by request). Put the JWT bearer grant type in `grant_types_supported`, and, to advertise support, optionally put the `wag` profile in `authorization_grant_profiles_supported`:

```json
{
  "grant_types_supported": ["urn:ietf:params:oauth:grant-type:jwt-bearer"],
  "authorization_grant_profiles_supported": ["urn:ietf:params:oauth:grant-profile:wag"]
}
```

Anthropic finds your token endpoint through the metadata that MCP authorization defines. When the protected resource metadata lists more than one authorization server, the first is the one used.